**Q: My embedded Zoom meeting is acting up and I'd like some logs. Also, where do I set the interface language? I'm using Component View.**

Both settings are display options of `client.init()` in Zoom Meeting SDK Web Component View. The `debug` option is a boolean that enables debug logging, and it defaults to `false`, so you set it to `true` to get the logs. The `language` option is a string that sets the UI language, with a default of `'en-US'`. The Component View skill in the partner-built Zoom plugin for Claude uses both in its initialization example:

```javascript
await client.init({
  zoomAppRoot: meetingSDKElement,
  language: 'en-US',
  debug: true,
});
```

Here `meetingSDKElement` is the container element for the meeting UI.